**Briefing: the Fitch Solutions plugin in the Claude marketplace**

*What it is.* Fitch Solutions is a plugin listed in the Claude marketplace, where it carries the tagline "Fitch credit intelligence, inside your AI workflow." The listing has an "Add to Claude" button that opens in a new tab.

*What it connects.* The listing names three bodies of content: credit research and data from Fitch Ratings, intelligence from CreditSights, and country and sector risk analysis from BMI. It says that all three arrive through a single, governed MCP (Model Context Protocol) connection.

*What users can ask for.* According to the listing, users can query five kinds of material directly inside their AI workflows: ratings, financials, key rating drivers, research, and deal insights.

*Where it is meant to run.* The listing describes the plugin as built for regulated environments, and it cites enterprise-grade authentication and entitlement controls as part of that design. These descriptions are the listing's own claims about the product.

*How many tools it has.* Eighteen tools appear on the listing, each identified by name. Every name begins with one of two prefixes. Eight start with "rdr-", such as rdr-get-ratings, and the other ten start with "cs-", such as cs-get-companies.